Vision is the stable Claude feature for sending images to the model as input. It has three entry points. On claude.ai, an image is uploaded the way any file would be, or dragged and dropped straight into the chat window. In the Playground, which is part of the Claude Console, images can be added directly to any **User** message block. From code, an image travels inside a Claude API request.